Knowing which classes a student is taking, which subjects are weak and where the outlines live requires reading `~/.claude/plugins/config/claude-for-legal/law-student/CLAUDE.md`. Building on an earlier deck incrementally requires `~/.claude/plugins/config/claude-for-legal/law-student/flashcards/[subject]/cards.md`, when that file exists. Together with whatever material the user supplies, these are the inputs loaded by the flashcards skill of the law-student plugin in anthropics/claude-for-legal, and the config file comes first.